**Q: I assumed `client.messages.create()` would hand me a string. Instead I got an object full of other stuff. Where's Claude's answer?**

It's in there. In the Anthropic Python SDK, `client.messages.create()` returns a response object that holds the generated text together with metadata about the request. In the basic example from the Claude Academy course "Building with the Claude API", which uses `claude-haiku-4-5` and the `anthropic<1` package, you read the text like this:

```python
from anthropic import Anthropic

client = Anthropic()

message = client.messages.create(
    model="claude-haiku-4-5",
    max_tokens=1000,
    messages=[{"role": "user", "content": "What is quantum computing? Answer in one sentence"}]
)

message.content[0].text
```

The last line, `message.content[0].text`, takes the first item of `content` and returns its `text`: for this prompt, a readable one-sentence definition of quantum computing without the surrounding metadata.